Chats are not guaranteed to disappear when Delete project runs. For a project in claude.ai's new projects experience, this Compliance API endpoint (Claude Enterprise only) can leave some chats in place. For example, a chat of an upgraded classic project stays when the call deletes its cloud session, although it can stop taking new messages. Delete chat is the endpoint that removes such a chat.